**Where do I list packages for a self-hosted environment?**

*First time setting up `self_hosted` on Claude Managed Agents. My agent needs a few libraries, so I started filling in `packages`, with `networking` next. What's the right format?*

Leave both out. In Claude Managed Agents (beta), `networking` and `packages` do not apply to an environment of `type: "self_hosted"`. Its `config` is the bare object, with nothing else inside:

```json
{"type": "self_hosted"}
```

Pass that as `config` when you create the environment with `POST /v1/environments`. One related point: a self-hosted environment does not limit the `web_search` and `web_fetch` tools. To control those, use the agent toolset, where `enabled: false` turns a tool off and `allowed_domains` / `blocked_domains` restrict it.